**Q: How does the StockPilot agent deal with supplier oddities that never show up in the CSVs, like a holiday shutdown?**

The `supplier-selection` skill in Anthropic's StockPilot workshop includes a table of overrides for the workshop's simulated suppliers, recording quirks absent from the catalog data. For example:

- SUP-02 Alpine Wholesale is closed Dec 20 – Jan 3.
- SUP-04 Sierra Outfitters has an unlisted 3% price break at 250+ units.
- SUP-09 Summit Source strictly enforces its minimum order quantity, rejecting smaller purchase orders rather than rounding them up.
- SUP-07 Ridgecrest Imports has lead times sensitive to port congestion, so its stated lead should not be relied on for an urgent order.

Claude is told to apply these overrides after computing each supplier's score. If one changes the pick, Claude must say so in the rationale.